Gateway buffering and read timeouts are the two suspects when only long replies fail on a self-hosted Claude Managed Agents server behind a model gateway. Which one applies depends on streaming:

- **Replies stream:** Turn off buffering in the gateway or, failing that, turn off streaming.
- **Replies don't stream:** Raise the read timeouts of the gateway and its proxies to match `limits.model_call_timeout`, 20 minutes by default.

Replies stream unless the server uses the `gateway` provider with `inference.gateway.streaming` off.